**Questions and answers: trade-study-report for engineering leads**

*What is it?* `trade-study-report` is a skill in Anthropic's Claude for Manufacturing plugin, a reference implementation that is not actively maintained. It turns a trade study matrix, in which design options are scored against weighted criteria, into a ranked comparison and a decision memo.

*Which measures is it tied to?* The skill names design cycle time and design decisions per quarter.

*Does it belong to one of the plugin's named chains of skills?* It does not. It consumes directly from `design-space-explore`, whose variant manifest supplies scores. The skill compares this pairing to the producer-consumer relationship between `breakdown-diagnosis` and `daily-production-report` in Chain 4.

*Where are the rules for reading a manifest?* They are in the plugin's shared `contracts/variant-manifest.md`, which the skill loads at Step 2 to read scores from either a generated manifest or a hand-authored one.

*Which file handles scoring?* `reference/matrix-and-scoring.md` is loaded for Steps 1 to 3. Its subjects are matrix validation, score citation, normalization and criterion direction.

*Can the sensitivity check be skipped?* No. `reference/sensitivity-analysis.md` is loaded at Step 4 every time, before a ranking is presented as final.

*What supports the final documents?* `reference/decision-memo.md` is loaded for Steps 5 to 7, covering constraint compliance, the memo itself and the comparison table.

*Must a plant connect its systems first?* No connector and no CAD backend are needed. The skill can work wholly from a completed matrix and figures pasted in.